Claude Mythos Preview (`claude-mythos-preview`) can use the web fetch tool on two platforms, the Claude API and Microsoft Foundry. Web fetch retrieves the full content of specified webpages and PDFs. The tool's general availability list is longer, since it also names Claude Platform on AWS and Claude Models on Google Cloud (Anthropic managed), so the platform deserves a check before pairing the tool with this model.